`created_at` and `created_by_actor_id` are read-only String attributes of `anthropic_federation_rule_workspace`, the resource in the public beta Anthropic Terraform provider that enables a federation rule for a workspace. The first records when the workspace was enabled for the rule. The second holds the tagged ID of the actor that enabled it, in the form `user_...` or `svac_...`, and it carries that value only if the actor is known.